To learn the width and height of a raw shared-screen frame in a Windows app built on the Zoom Video SDK, call two methods on the frame object once a null pointer has been ruled out. The Zoom plugin's screen-share example leaves the callback early on null and only afterward reads the size:

```cpp
if (!data) return;
int width = data->GetStreamWidth();
int height = data->GetStreamHeight();
```

Here `data` is the parameter that the SDK passes to `onRawDataFrameReceived`, the frame callback of the raw data pipe delegate, and its type is `YUVRawDataI420*`.